`CLAUDE_CODE_DISABLE_REFUSAL_FALLBACK=1` turns off the automatic model switches that Claude Code makes after a flagged message. The setting appears in the changelog entry for Claude Code 2.1.312, which extended those switches so that they also cover model names Claude Code doesn't recognize, with custom deployment names given as an example.

```
CLAUDE_CODE_DISABLE_REFUSAL_FALLBACK=1
```